**Side by side: Bundle instructions and channel instructions in Claude Tag**

Claude Tag has two places to put instructions. One is a Bundle, which is attached to Slack channels or workspaces and is edited with the Update Bundle request. The other is the settings of a channel or workspace itself. The Claude Tag API, a beta that only Claude Enterprise organizations can call (beta header `experimental-claude-tag-2026-10-21`), treats the two differently, so code written for one can misbehave against the other.

| Question | Bundle | Slack channel or workspace |
| --- | --- | --- |
| What happens to text made only of white space? | Rejected with `400` | The instructions are cleared |
| Do its settings show an attached Bundle's instructions? | Not applicable | Never, even in a read of what applies in a channel |

The first row matters most when one form feeds both requests. A user who leaves three spaces in a text box wipes a channel's instructions, while the identical value sent for a Bundle fails, because non-empty text needs at least one visible character.

A Bundle is cleared with `""` or `null` in `instructions`. Prefer this body:

```json
{"instructions": ""}
```

Some clients omit a field whose value is `null`, and an omitted field means that nothing changes.

Update Bundle also answers `400` when the text holds hidden characters: control characters, directional formatting characters, or runs of invisible characters. Tabs, line feeds, and carriage returns are exempt from that check. When the submitted text matches the stored instructions exactly, the API runs neither the visible-character check nor the hidden-character check.

Attaching a Bundle doesn't bring the two places together. The channel's or workspace's settings stay as they were after an attach and after a detach.